**Q: When the 4D Framework says "Delegation," doesn't that just mean handing AI as much work as I can?**

No. In the 4D Framework for AI Fluency, taught in Claude Academy's AI Fluency for Builders course, Delegation means deciding what AI handles and what stays with you. Keeping a task for yourself is as much a Delegation decision as handing one over.

For builders, this competency covers decisions about what AI should and shouldn't handle in their builds. A question such as "Should AI write this module, or should I?" belongs here. Delegation sits in the framework's outer loop alongside Diligence, and that loop guides the bigger choices about when and how to use AI.